Yesterday a data engineer stopped the terminal process that let her phone reach Claude Code on her workstation. Today she would like that same session back, not a fresh one.

Claude Code's Remote Control server, started with `claude remote-control`, has two flags for this, both requiring Claude Code v2.1.200 or later. `-c` or `--continue` brings back the session that the last server in this directory started with, instead of creating a new one:

```bash
claude remote-control --continue
```

When she knows exactly which session she wants, `--session-id <id>` brings back that one session by its ID.

The two flags can't be combined with each other, and neither works with `--spawn`, `--capacity`, or `--create-session-in-dir`. If the earlier server ran with `--no-create-session-in-dir`, its sessions were archived when it stopped and there is nothing to resume. Remote Control requires a subscription plan and doesn't support API keys.